**How an MCP server labels what it asks the client for**

When a Model Context Protocol (MCP) server on the 2026-07-28 specification needs input, it picks a string identifier for each thing it wants and pairs that identifier with a request object containing `method` and `params`. The object may be a `CreateMessageRequest`, a `ListRootsRequest` or an `ElicitRequest`, for example.

```json
{
  "capital_of_france": {
    "method": "sampling/createMessage",
    "params": {
      "messages": [
        {
          "role": "user",
          "content": {
            "type": "text",
            "text": "What is the capital of France?"
          }
        }
      ],
      "systemPrompt": "You are a helpful assistant.",
      "maxTokens": 100
    }
  }
}
```

The resulting map, part of the Multi Round-Trip Requests (MRTR) pattern, is an `InputRequests` object.